**Q: My Claude Code `/loop` with no interval went silent. I never pressed a key to stop it. What happened?**

A loop without an interval is self-paced, meaning Claude picks the delay after each iteration. Such a loop can stop when an iteration ends without Claude scheduling the next one, so no keypress is required for it to go quiet. For that situation, `CLAUDE_CODE_LOOP_KEEPALIVE` is the way to get one extra iteration about 20 minutes later. Another possible cause is deliberate: once the task is complete, Claude can end a self-paced loop by calling the `ScheduleWakeup` tool with `stop: true`, which cancels the pending wakeup immediately.